The owner of a media agency's Claude organization set a marketplace allow list on Monday. On Friday, an old third-party marketplace is still in use, and a video editor has just uploaded a plugin file that came from outside the approved source. The owner suspects that the setting failed.

It worked as designed, but `strictKnownMarketplaces` and `blockedMarketplaces`, the allow and block lists in Claude Code managed settings, have two gaps. They don't re-check existing marketplaces, so anything added before the lists were set stays until someone removes it. They also don't check uploaded plugins.

The old marketplace therefore has to be removed by hand. To stop users from uploading plugin files, the owner opens Organization settings > Plugins & skills, goes to the "Policy" tab and turns off User-created skills.